**If the shelf is low, reorder; repeat for every branch**

A bakery chain's ordering agent follows simple logic: check flour stock at each branch, and where it is under a threshold, fetch the supplier's price. Done with ordinary tool use, every check and every branch of that logic costs another trip through the model.

Programmatic tool calling on the Claude API fits this shape. It presents the developer's tools to a supported model, such as Claude Opus 5.6, as callable Python functions inside a code execution container. Claude is trained on large amounts of code, and the feature draws on that strength: chained calls, loops and conditionals become ordinary Python control flow instead of a series of model round trips. It requires code execution tool version `code_execution_20260120` or later. Workflows where each call depends on Claude reasoning over the previous result are a weak fit.